Game studios use a dialogue-writing tool by typing prompts about their characters, and the tool's founder wants to add a plan under which those requests aren't kept. Some of the Claude models behind the tool require data retention, and she assumed that ruled the plan out.

This is the case that zero data retention (ZDR) for end customers is meant for: a company runs its customers' requests on models that require data retention and offers ZDR to the eligible ones. It isn't open to everyone. Only some companies can offer it, and only on certain models.

Since the studios prompt the model, the tool is a promptable offering, which brings two requirements: accepting terms and checking which studios are eligible. To learn whether her company qualifies, the founder looks for the terms in Anthropic's Verification Portal, and asks her account team if they aren't shown.